**How to Start with QuickBooks in Claude When You Are New to QuickBooks**

Intuit QuickBooks in Claude is a plugin that lets business owners manage their books in Claude. Anthropic launched it on December 8, 2026. These steps take a person with no QuickBooks account from installation to a first rule.

**1. Check availability.** The plugin is offered in the U.S. on all Claude plans. Some features depend on which QuickBooks plan you have.

**2. Install the plugin.** You install it from the Claude Marketplace. After installation you either connect a QuickBooks account you already have or create a new one.

**3. Create the account.** If you are new to QuickBooks, the plugin can walk you through creating an account in minutes.

**4. Connect bank accounts and cards.** The plugin helps you make these connections. Anthropic reported on December 8, 2026 that among customers new to QuickBooks who start in Claude, 62% connect a bank account in their first week.

**5. Bring in sales.** The plugin helps you bring in sales from systems such as Shopify, PayPal, Stripe, and Square.

**6. Teach it how your business works.** When a vendor always belongs in the same category, tell Claude to remember that as a rule. No rule is used until you have approved it, and that applies to each rule individually.